Someone signs in to an online course platform with Claude for the first time, and the email address matches an existing student account. The developer must decide whether the match is enough to let them in.

Sign in with Claude (beta) settles this with the `email_verified` claim in the ID token, the signed JWT describing the user. The claim is either `true` or absent. When it is `true`, the platform uses the matching account and no login to it is required. When it is absent, the student has to log in to that account once to prove it is theirs. This applies even if the browser is already logged in to it. Should they log in to some other account at that prompt, the platform doesn't link it. After a successful match, it stores the token's `sub` claim on the account.